Lena, a QA engineer, starts a fresh conversation with Claude for every bug ticket. A colleague told her that `Ctrl+N` does this in VS Code, yet pressing it on her Windows laptop never gives her a new conversation.

The shortcut belongs to the New Session command of the Claude Code VS Code extension: `Ctrl+N` on Windows and Linux, `Cmd+N` on Mac. It starts a new conversation only when two conditions hold. The `enableNewConversationShortcut` setting must be `true`, and Claude must be focused.

To handle the first, Lena presses `Ctrl+,` (`Cmd+,` on Mac), searches for "Claude Code", and sets `enableNewConversationShortcut` to `true`. For the second, she runs the Focus Input command from the editor, which moves focus to the prompt box, and then presses `Ctrl+N`.